Two teams at an online bookstore share one AWS account. The recommendations team reaches Claude through the company's AWS-based access, and the search team now wants to attach the same account to its own Anthropic organization.

The search team should stop before clicking **Link account** in Anthropic's Verification Portal. When another of your Anthropic organizations already uses a cloud account, contact your Anthropic account team before linking it. Such an organization is easy to overlook, since it may sit behind a cloud offering. Two examples are the organization behind Claude Platform on AWS and the organization behind Claude Models on Google Cloud (Anthropic managed). If the recommendations team works through Claude Platform on AWS in that account, this case applies. The same holds for a Google Cloud project used through Claude Models on Google Cloud (Anthropic managed). A link made anyway can't be unlinked or moved without Anthropic's help.